Every request from a language-tutoring chatbot started failing with a 400 error after one small change. The bot reaches Claude through OpenAI SDK compatibility, and its developer wanted the model to reason only on hard grammar questions. She had added this setting, copied from a Messages API request:

```json
"thinking": {"type": "adaptive"}
```

That value selects adaptive thinking, in which Claude determines whether and how much to think. OpenAI SDK compatibility on Claude Platform rejects `"adaptive"` with a 400 error, so the value has to come out of requests sent there. Anthropic's guide to OpenAI SDK compatibility lists the values that do work.

If the tutor needs to ask for adaptive thinking explicitly, the call belongs on the Messages API (`messages/create`). There, Claude Opus 5.5 accepts `"adaptive"`, and it also thinks adaptively when a request has no `thinking` field at all.